**Reference sheet: tool names in the Breezing connector**

Breezing, a crypto accounting product, exposes named tools to Claude through its marketplace connector. A tool is a single operation that Claude can call. The names are easier to remember alongside the job that Breezing does. By the account in its Claude marketplace listing, it pulls in transactions from more than 70 blockchains and exchanges, values them in the user's base currency, works out cost basis and net gain or loss, and books journals to Xero, QuickBooks Online and Bexio.

**Companies, contacts, assets and issues.** This group includes:

- Companies: `companies_list`, `company_get`, `company_update`
- Contacts: `contacts_create`, `contacts_get`, `contacts_list`, `contacts_update`
- Assets: `assets_list`, `assets_update`
- Issues: `active_issues_list`, `active_issues_refresh`

**Calculation and reporting.** Among these tools are two for balances, `balances_calculate` and `balances_get`, along with `ngl_calculate`. Three more begin with the prefix `reports_create_`: `reports_create_account`, `reports_create_explorer_balances` and `reports_create_token`.

**Accounting platforms.** The prefix identifies the platform. QuickBooks Online tools begin with `qbo_`, and Bexio tools begin with `bexio_`.

- QuickBooks Online: `qbo_sync`, `qbo_accounts_create`, `qbo_accounts_refresh`, `qbo_classes_refresh`, `qbo_entities_refresh`
- Bexio: `bexio_sync`, `bexio_accounts_refresh`

Both of these platforms have a sync tool and an accounts refresh tool under matching names, such as `qbo_sync` and `bexio_sync`. The listing operation for companies uses the plural `companies_list`, while the get and update operations use the singular, `company_get` and `company_update`.